**Heavy platform traffic and status 529**

High traffic summed over all users of the Claude API can overload it for a while, and the resulting response is status 529 with type `overloaded_error`. A request that includes a JSON output schema may also get a 529 if the API is unable to compile that schema at the moment. Trying the request again later is the remedy for that compilation case.